Reviewing every pull request automatically, triggering a review when critical files change, handling new external contributors specially, enforcing team standards with custom checklists, and running OWASP-aligned security analysis are all documented review patterns. Beyond reviews, there are patterns for scheduled repository health checks, issue triage and labeling, keeping docs in sync with code changes, and creating tracking comments in automation mode. Complete working examples, configuration details and expected outcomes accompany every one in the Solutions Guide of Claude Code Action.